**sec-default README: when a plugin is one "managed settings install"**

The README of Claude Code's `sec-default` mod sets a narrow test for treating a plugin as the organization's. A plugin counts as one that managed settings install only when it is read in place from a folder those settings name. If the settings merely enable it by id and it loads from a copy on the person's machine, whether a marketplace download or the person's own folder under that id, it is not treated as the organization's, for its hooks or for its environment writes.